After moving a spreadsheet-formula helper from Claude Opus 4.6 to Claude Opus 4.7, a developer notices a change. The helper runs on a cheap, fast setting, and it now repairs the one formula that the user pointed at and leaves the neighboring cells alone.

That pattern matches how the newer model treats effort, the Messages API setting (`output_config.effort`) that governs how many tokens Claude spends. Claude Opus 4.7 follows effort levels more strictly than Claude Opus 4.6 does, and the difference is strongest at `low` and `medium`. At lower levels, Claude Opus 4.7 limits its work to the request and avoids doing more than was asked.

If the neighboring cells should be checked too, the request can ask for that. For intelligence-sensitive work, `high` is the recommended minimum for most workloads on Claude Opus 4.7, set with `output_config={"effort": "high"}` in the Python SDK.